The sprint board for a crop-report generator, sold to farm cooperatives, has two cards nobody has estimated yet: "check whether customers qualify" and "record the result." The engineering manager wants to know if both are really needed before the product ships on Claude Platform.

That depends on which Enterprise Frontier Safeguards (EFS) path the team is on. When a platform answers No to the question about its end users and also holds the key and bucket, it uses one user profile for its whole application. That path skips the eligibility check and the eligibility mark, so both cards can come off the board.

Other work remains. The single user profile needs approval for the whole application, its ID goes on every request in the `anthropic-user-profile-id` header, and the profile is used only with the key and bucket that the team holds.